**`name` in the `server_tool_results` tool lists**

`name` (String) is the single attribute of each entry in the `tools` lists under `server_tool_results.except` and `server_tool_results.only`, in the Anthropic Terraform provider's `anthropic_beta_agents` data source. Those lists say which tools' results do not or do contribute URLs that web_fetch may fetch. The attribute is read-only and holds the name of the tool. Comparison is exact, which makes upper and lower case letters different. Both paths below sit under `items.tools.agent_toolset_20260401.configs`.

```
web_fetch.url_sources.server_tool_results.except.tools.name
web_fetch.url_sources.server_tool_results.only.tools.name
```